A food truck operator has never picked a format for his reports and is curious what he will see when his quarterly tax materials are done. In the tax-prep skill in Anthropic's small-business plugin, the default output is a visual artifact: the cover of the accountant packet rendered as an HTML page in the house style. The page opens with the not-tax-advice line, "Prepared for review by your accountant — not tax advice." The estimate appears as the lead stat tile together with its due date. The page also carries the assumptions table and the accountant checklist, laid out as rows. Only the cover is rendered this way. The documents inside the packet keep their own formats, so the operator gets an HTML cover page alongside those documents.